**Q: Our Claude access is through Google Cloud, the Anthropic-managed option. What does the URL look like for pulling one skill, and how do I log in?**

On Google Cloud (Anthropic managed), the Get Skill request goes to `claude.googleapis.com`, with your project and workspace in the path:

```bash
curl https://claude.googleapis.com/v1/projects/$ANTHROPIC_GOOGLE_CLOUD_PROJECT/locations/global/workspaces/$ANTHROPIC_GOOGLE_CLOUD_WORKSPACE_ID/invoke/v1/skills/$SKILL_ID \
    -H 'anthropic-version: 2026-10-21' \
    -H "Authorization: Bearer $(gcloud auth application-default print-access-token)"
```

The location segment is `global`, and the familiar `/v1/skills/$SKILL_ID` part follows `/invoke`. For authentication, the command runs `gcloud auth application-default print-access-token` and sends the resulting access token as a Bearer token. Set the project, workspace ID and skill ID variables before you run it.